**I assumed Claude Cowork can only analyze CSVs I export by hand. Last time, the numbers in my write-up didn't match our dashboards. Any fix?**

Exports aren't the only route. In Claude Cowork you can add a connector for each tool you want Claude to use, such as Amplitude or Databricks, so that it works directly with your systems. You control the permissions and access. For your mismatch problem, the Databricks connector is the relevant one: it lets Claude query the metrics tables directly, so the narrative explaining what moved and why cites the same numbers as the dashboards. Each tool needs its own connector, so add both if you want Claude to use Amplitude as well as Databricks.